Plugin and marketplace maintainers who place a `$schema` key in `plugin.json`, or who put `$schema`, `version`, and `description` at the top level of `marketplace.json`, had those keys accepted by Claude Code's validator from version 2.1.120 onward. That release came out on April 28, 2026. The validator whose accepted fields were widened is run with this command:

```bash
claude plugin validate
```